`options.hyperlink` is the property on a cell object that adds a hyperlink to a table cell in pptxgenjs, the library used to create the PowerPoint slide. The S&P Global funding-digest skill uses it for Capital IQ deal links, with the text "View →" in muted blue 9pt Arial. Here `transactionId` holds the deal's transaction ID:

```javascript
{
  text: "View →",
  options: {
    hyperlink: {
      url: `https://www.capitaliq.spglobal.com/web/client?#offering/capitalOfferingProfile?id=${transactionId}`
    },
    color: "2B5797",
    fontSize: 9,
    fontFace: "Arial"
  }
}
```